# `CLAUDE_CODE_CLIENT_CERT` and `CLAUDE_CODE_CLIENT_KEY` in Claude Desktop on 3P

`CLAUDE_CODE_CLIENT_CERT` and `CLAUDE_CODE_CLIENT_KEY` are the variables to check when an LLM gateway requires a client certificate and only the Code tab of Claude Desktop on third-party (3P) works. See whether they are set in `~/.claude/settings.json`. Sessions in the Claude tab don't read that file, so values placed there never reach them. Move each `CLAUDE_CODE_CLIENT_*` variable to Claude Code managed settings.